**Decision guide: which of Anthropic's findings on Claude Code auto mode fits your working style**

Auto mode has a classifier review Claude Code's tool calls in place of permission prompts. The findings below were reported by Anthropic in August 2026 and are sorted by the situation they bear on.

**If you leave tasks running for hours.** Anthropic said auto mode lets Claude work autonomously for longer stretches, which makes models built for long-running work, like Claude Opus 5, more practical to leave running for hours on large tasks.

**If you care about team output.** Among Teams & Enterprise adopters, auto mode users shipped about 25% more PRs (pull requests). Anthropic named Adobe, Nuro, Gusto, and Garner Health as companies with teams already running it as their production default.

**If you rely on reviewing prompts yourself.** In a controlled study conducted in a test environment, 1,053 paid testers each met one clearly dangerous command. They caught it 143 times, or 13.6%; auto mode blocked 937 of the same commands, or 89%. Auto mode stopped 800 commands that a person had approved, and people stopped only 6 that auto mode let through.

**If your sessions involve many approvals.** Testers in that study blocked about 17% of dangerous commands early in a session but about 5% once 50 or more prompts had gone by. Session length made no difference to auto mode's block rate.

**If you have already switched prompts off.** Anthropic's data showed this to be widespread: 62% of users had used `bypassPermissions` or chosen "don't ask again" on Bash, and 25% of interactive sessions began in bypass permissions mode.